**Comparing one field with one value in a moderation rule**

To say "the bonus is above 1000" in the Claude Cookbook content moderation rule language, a rule names a field, an operator and a value:

```json
{"field": "bonus_amount_usd", "op": "gt", "value": 1000}
```

Twelve operators can fill `op`: eq, neq, gt, gte, lt, lte, in, not_in, contains, not_contains, regex and exists. An object of this shape is called a leaf assertion, and larger conditions are built by wrapping leaves in `all`, `any` or `not`. The bonus example is synthetic and reflects no real advertising requirement.